While Claude Desktop is running, it looks for a changed managed configuration every 10 minutes by default. An administrator can shorten the gap to as little as 2 minutes or lengthen it to 30. Should the change require a restart, the `relaunchEnforcementHours` countdown begins, which limits how many hours users may go on working first. The gap between checks is the integer key `configRecheckIntervalMinutes`, supported since version 1.46388.1 and labeled "Configuration re-check interval" in the app.